`GetVault` and `UpdateVault` are the two IAM actions that authorize vault credential routes on Claude Platform on AWS. `GetVault` covers the reads, `GET /v1/vaults/{id}/credentials` and `GET /v1/vaults/{id}/credentials/{id}`. `UpdateVault` covers creating, updating, archiving and deleting credentials:

```text
POST   /v1/vaults/{id}/credentials
POST   /v1/vaults/{id}/credentials/{id}
POST   /v1/vaults/{id}/credentials/{id}/archive
DELETE /v1/vaults/{id}/credentials/{id}
```

`DeleteVault` plays no part in the final route, even though its method is `DELETE`.